The `search-strategy` skill belongs to the enterprise-search plugin in the GitHub repository anthropics/knowledge-work-plugins. When a search query is ambiguous, it instructs Claude to prefer asking one focused clarifying question over guessing. Asking is limited to two situations. In the first, the query has genuinely distinct interpretations that would produce very different results. In the second, the ambiguity would significantly affect which sources to search, meaning which connected tools, such as chat, email or a wiki, receive a query.